**`size_bytes` on an uploaded file**

`size_bytes` is a number-or-null field on each entry of a message's `files` array in the Compliance API's Get chat messages response (`GET /v1/compliance/apps/chats/{claude_chat_id}/messages`). The `files` array holds binary attachments uploaded by the user. The field gives the size in bytes of the file's preferred downloadable variant, if that size is known. Older files that were uploaded before size was recorded have null. An upload named `dashboard_mockup_v1.pdf`, for example, can show `"size_bytes": 12345`.